**Am I right that openshell-policy checks a sandbox's policy again when the sandbox is reused, and not only at creation?**

Yes. In the openshell-policy reference in anthropics/claude-quickstarts, the dispatcher hook (`dispatcher/hook.sh`) proves policies at more than one point. Before a new OpenShell sandbox gets its starting policy, `agentpolicy prepare` must prove that policy inside the signed ceiling, the human-signed file stating the most network access that kind of agent may ever hold. The hook writes the policy only after that proof. Then `agentpolicy verify-sandbox` proves the policy that the OpenShell gateway reports for the sandbox, right after it is made and each time it is reused or restarted. A reused sandbox whose policy no longer fits is replaced.